**Why listed memory versions show `"content": null`**

A plain call to List Memory Versions on the Claude API (beta) returns versions without their text. List operations on memory stores use the `basic` view by default, as do create and update operations, and `basic` omits `content`. Only retrieve operations start from `full`. To read the text of each version in a list, request the other view, keeping in mind that such a page carries 20 items at most:

```
GET /v1/memory_stores/{memory_store_id}/memory_versions?view=full
```

The query parameter that switches between `basic` and `full` is `view`.